To let a reviewer batch similar judgments, the tabular-review skill's workbook gathers every `unclear` or `needs_review` cell into a verification work queue sorted by column. Each flagged cell becomes a row showing Document, Column, State, Value (if any), Quote, Location and Note. In the Excel Output Spec of the corporate-legal plugin (anthropics/claude-for-legal), this queue is the sheet named `Flags`.